`grading.json` is the output of the grader agent in skill-creator, a plugin in Anthropic's anthropics/claude-plugins-official repository. It is located at `<run-dir>/grading.json`. The file's top-level fields are `expectations` (graded expectations with evidence), `summary` (aggregate pass/fail counts), `execution_metrics` (tool usage and output size), `timing` (wall clock timing), `claims` (extracted and verified claims), `user_notes_summary` (issues flagged by the executor) and `eval_feedback`, which is optional.